A single sign-on token says who issued it in its `iss` claim and whom it is meant for in its `aud` claim. On a self-hosted Claude Managed Agents server, the first corresponds to `issuer_url`, which must be copied exactly from `iss`, and the second to `audiences`, the permitted `aud` values. Every `auth.issuers` entry requires both. Reusing tokens that an existing application holds is possible by adding its client ID to `audiences`. Whoever possesses such a token is then accepted, so this suits only applications whose tokens are sent nowhere else.